**Our MDM profile restricts Claude Code models on every laptop, so cloud sessions launched from those laptops are covered too, right?**

No. Cloud sessions on web and mobile, and those started from the Claude Desktop app, run by default on Anthropic-managed VMs. An MDM policy or managed settings file installed on the laptop never gets to those machines. To limit them, put your `availableModels` allowlist in server-managed settings, which come from the admin console. That route has two gaps of its own: server-managed settings aren't delivered to Claude Tag sessions, nor to sessions on a self-hosted runner that uses Amazon Bedrock or Google Cloud's Agent Platform.